**Who renews the OAuth token if it expires while my Claude Managed Agents session is still talking to an MCP server, me or Anthropic?**

Anthropic does, provided the credentials come from a vault. A vault is the Claude Managed Agents (beta) resource that contains stored OAuth credentials. Your part is to create the vault, register the credentials in it, and reference it through `vault_ids` when you create the session. From there, Anthropic manages token refresh on your behalf for the MCP tools that require authentication. In Python the reference looks like this:

```python
vault_session = client.beta.sessions.create(
    agent=agent.id,
    environment_id=environment.id,
    vault_ids=[vault.id],
)
```